Every morning a newsroom's data editor runs a handful of terminal scripts that have Claude tag incoming wire stories by topic. She installed Anthropic's command-line tool through Homebrew, a colleague downloaded a release build, and both wonder whether the newer API version means finding a different installer.

The tool is the `ant` CLI, and its version 2.0.0 is the first to use Claude API version `2026-10-21`. Upgrading to 2.0.0 is how their scripts switch over. The Homebrew command stays the same, and so do the release downloads, so each of them keeps the install method already in use. Only installs made with `go install` need a changed path, with `/v2` added.

After upgrading, she checks the scripts against the breaking changes in `2026-10-21`, makes any changes the new CLI version needs, and tests before the scripts go back into the daily routine.